A contract-drafting tool on Claude Opus 5.6 swaps its system prompt halfway through a conversation by copying the chat, and the copy's first request fails with a 400. The tool uses the SDK helper for message threads (beta), in which the Messages API stores a conversation briefly and `system` or `tools` can change only through a new thread. The developer made the copy with the helper's `fork`. On Claude Opus 5.6, Claude Sonnet 5.6 and several other models, changing `system` or `tools` makes the `thinking` and `redacted_thinking` blocks already in the conversation invalid, and the create request can return a 400. A fork keeps those blocks. The fix is to take the thread's `params`, remove every `thinking` and `redacted_thinking` block from `messages`, and start the new thread from that. Claude Opus 5.6 then answers without the earlier reasoning.